A contract-drafting editor passes Claude's long drafts through a tool call, and its developer wants the text to show up while it is being written. After `eager_input_streaming` is added, a test on Claude Models on Google Cloud (Anthropic managed) comes back with a 400. The developer starts to suspect that the whole platform is unsuitable.

That conclusion goes too far. The feature behind the field is fine-grained tool streaming, and it is supported on this Anthropic-operated platform, as are Messages, streaming and tool use in general. The one caveat concerns the field: if `eager_input_streaming` returns a 400, leave it off. The developer deletes it from the request, resends, and keeps the editor on the same platform. Where the field is accepted, it can stay.